**Self-test: four failures in the Plugins API**

Decide the next action for each Claude Platform Plugins API scenario, then compare it with the answer.

**1. An SDK client with default settings calls Create a version and reports `429`. Is waiting and resending enough?**
No. The SDK, like the `ant` CLI, may have sent the upload up to three times and shows only the last response. An earlier send could have stored it, so find out first. The same holds for a `409` with no `error_code`.

**2. A single request returns `404`, and the IDs are correct.**
A `404` almost never means that the upload was stored. Go through the other causes of a `404`, and if none fits, treat the response as a `5xx`, which might have stored it. A `409` is likewise almost never stored, but `plugin_name_taken` first raises the question of whether your earlier attempt created the plugin.

**3. A repeat upload returns `registration_pending` (stored, skills not fully registered) again, with `x-should-retry: false`.**
Stop, and give support the `request_id`. With `true`, you would wait for `retry-after` and upload again up to your own limit, since every upload adds a version. Setting `served_version_id` to an earlier working version registers its skills again but pins the plugin irreversibly.

**4. The content scan is `errored` with `scan_invalid_archive` (hyphenated under the `ce-plugins-2026-09-01` beta).**
Change the files and store a new version. Suspect very repetitive content, or paths differing only in letter case, Unicode normalization, or trailing dots and spaces, such as `Read.md` and `read.md` in a plugin synchronized from Git. Rename one file of such a pair.